**Q: Setup for our MCP tunnel in Claude Enterprise has no valid token. If I keep retrying the same run, will it eventually go through?**

Retrying is the wrong repair. Setup can need a setup token, for example to add its certificate authority (CA) to the tunnel. When it needs one and has none that is valid, follow the procedure for running setup with a new token, which starts with an Owner creating a token for this tunnel under **Setup tokens**. Should the new token fail in the same way, contact your Anthropic account team.

A passing run isn't the last step. If setup interrupted an install or another procedure, go back and finish it. If it interrupted nothing, check whether you need to switch to a CA that setup added.